Three helper blocks have piled up in a wedding-planning app's Python backend. One picks which function to run when Claude asks for a vendor search or a seating lookup, another gathers several requests made at once, and a third wraps failures so they reach Claude without crashing the server. The developer suspects none of this is specific to weddings.

The SDK tool runner absorbs all three. It is where Anthropic's "Build a tool-using agent" tutorial finishes: multi-tool handling, parallel calls and error handling are first written by hand, then collapsed into this one abstraction. In Python, each tool becomes a function, the list goes to `client.beta.messages.tool_runner()` in the SDK's beta namespace, and the final message is retrieved once the loop completes. Error wrapping, result formatting and conversation management happen internally. TypeScript developers call `client.beta.messages.toolRunner()`, and Go developers call `client.Beta.Messages.NewToolRunner()`.